**Q: Has Anthropic measured any coding workload where shrinking the output limit cost nothing in accuracy?**

Yes, on SWE-bench Pro. On August 26, 2026, Claude Fable 5.1 at its default effort ran a 100-problem subset once with a 16,384-token output cap and once with a 64,000-token cap, and it solved 94 of the 100 problems both times. Two cautions apply. It was one run per cap, and the subset was stratified from a 482-problem set, so its scores are not comparable to that set's scores. The effect also depends on the workload: on Anthropic's internal repository tasks, only 9 of the 117 Fable 5.1 attempts that the 16,384-token cap ended still passed.